A special education teacher tried `k12-lesson-differentiation`, the skill that adapts an existing lesson into tiered versions, and something did not work as she thought it should. She wants to tell the people who maintain it, in a form they can act on.

According to the CONTRIBUTING.md of anthropics/k12-teacher-skills, the GitHub repository that contains the skill, problems are reported by opening an issue on GitHub. When the issue is a bug, the report should include five things:

- steps to reproduce
- expected behavior
- actual behavior
- environment details
- relevant logs or error messages

In her issue she lists what she did in order, states what she expected and what happened instead, describes the setup she was using, and pastes in any error message she saw.